**Worked example: one finished turn against your own storefront**

Suppose a retailer's app builds on the Claude Agent SDK's loop and renders a response only when a turn is complete. That is the case for which the README of `shopping_agent_sdk`, the Agent SDK runtime of the shopping agent in Anthropic's `anthropics/commerce-agents` repository, recommends the package. The retailer has written `MyStorefrontBackend`, its own `StorefrontBackend`.

```python
from claude_agent_sdk import ClaudeSDKClient
from shopping_agent_sdk import make_options, run_turn

options, toolset = make_options(backend=MyStorefrontBackend())   # backend defaults to the mock
async with ClaudeSDKClient(options=options) as client:
    result = await run_turn(client, "I need a tent for two people", toolset=toolset)
    result.text          # the reply
    result.ui            # [{"component": ..., "payload": ...}] to render
    result.tool_calls    # tool names in call order
```

The `make_options` call returns two objects. The options configure the Claude Code CLI that the SDK starts: the CLI is kept from loading any `CLAUDE.md` above the working directory, `verbatim_prompts` is set, and file mentions are switched off. As a result, "I need a tent for two people" is sent to the model exactly as written.

The toolset holds the session's provenance state and a `MemoryStore` that lives in memory. The retailer could also pass `config`, `session_id`, `user_id`, `max_turns`, or `skills_dir` to use its own skills directory instead of `../skills`. For durable memory, it would construct `ShoppingToolset(memory_store=...)` itself and assemble the options as `agent.py` does.

Once `run_turn` returns, the app shows `result.text`, renders each component and payload in `result.ui`, and can read `result.tool_calls` to see which tools ran and in what order.